**`http.request.resend_count`**

`http.request.resend_count` is an integer attribute on the OpenTelemetry spans that the Anthropic SDK emits for requests, such as `anthropic.messages.create`. It gives the number of times the SDK resent the request. Resends count regardless of their reason, and a retry is one example. If the SDK sent the request only once and never resent it, the attribute is absent from the span.